**Q: Writing the Kubernetes Secret for our self-hosted Claude Managed Agents server's keys by hand. Any entry that's easy to forget?**

Include `CMA_STORE__CREDENTIALS_ENCRYPTION_KEY`. On Kubernetes, the Secret that holds the server's keys must have that entry, and the rule applies even when the value is empty.

The entry supplies `store.credentials_encryption_key`, which encrypts stored credentials in the database and is 32 random bytes in base64. The server doesn't start without a key unless `store.allow_unencrypted_credentials` is `true`, and then it stores credentials in plain text. Even with that flag, a Kubernetes deployment needs a real key if its database has ever had one, if `git.allowed_hostnames` is set, or if it stores OAuth credentials without a secret manager.